A Claude Enterprise member who has spent `"60000"` against a cap of `"75000"` sits at exactly 80 percent, so a report with an 80 percent threshold flags them, since the test is at or above. Members capped at `"0"` need no calculation and count as at-limit from the outset. The Spend Limits API cannot filter for this condition on the server, which leaves the math to your code. For every member with a positive cap, divide `period_to_date_spend` by `amount`.